# Which review does `brand-review` run? A decision guide

The `brand-review` skill, part of the Marketing plugin in Anthropic's `anthropics/knowledge-work-plugins` repository, has two review paths. The path depends on whether brand guidelines exist.

**If a brand style guide is configured in local settings,** the skill has Claude use it automatically. Content is then evaluated on Voice and Tone, Terminology and Language, Messaging Pillars, and Style Guide Compliance.

**If no guide is configured,** Claude is instructed to ask for one, which the user can paste, share as a file or describe. Failing that, a generic review applies, with three criteria:

| Criterion | What is examined |
|---|---|
| Clarity | Main message clear within the first paragraph, concise sentences, logical structure, no ambiguous statements or unclear references |
| Consistency | Steady tone, uniform formatting, no switching between synonyms for one concept |
| Professionalism | No typos, grammatical errors or awkward phrasing, a tone suited to the audience, claims that are supported |

**On either path,** six legal and compliance flags are always checked: unsubstantiated claims, missing disclaimers, comparative claims, regulatory language, testimonial issues and copyright concerns.

**If the user wants help writing the voice down,** the skill offers its Brand Voice Documentation Framework, which also serves for evaluating content. According to the framework, a complete brand voice document has seven areas: Brand Personality, which defines the brand as if it were a person; Voice Attributes; Audience Awareness; Core Messaging Pillars; Tone Spectrum; Style Rules for grammar, formatting and language; and Terminology, meaning preferred and avoided terms.